Duplicate entries keep surfacing in a law-publishing company's morning approvals email. An editor asked for more Claude Enterprise allowance on Monday, a script granted it that afternoon, and yet her ask still shows as waiting on Tuesday.

The script called `POST /v1/organizations/spend_limits`. In the Spend Limits API (Claude Enterprise organizations only), that endpoint writes the per-user override, the member's own cap, and does nothing to a pending increase request. To settle the request and set the new cap together, approve it with `POST /v1/organizations/spend_limit_increase_requests/{id}/approve`. In the Python SDK:

```python
client = anthropic.Anthropic()

approved = client.beta.organization.spend_limits.increase_requests.approve(
    "slir_01AbCdEfGhIjKlMnOpQrSt", amount="75000"
)

print(approved.id, approved.status)
```

The `amount` is the new cap as a decimal string in minor units, such as cents. Both endpoints are `POST` calls, so the Enterprise Admin API key must carry the `write:spend_limits` scope.